The Page 1 financial and valuation metrics table in the initiating-coverage skill's report template, from Anthropic's anthropics/financial-services repository, has five year columns. Three cover historical years and two cover projected years, namely the current year and the next. The header row is:

```
[Year-3]A   [Year-2]A   [Year-1]A   [Year]E    [Year+1]E
```

A note under the table explains the suffixes: "A" marks actual/historical years and "E" marks estimated/projected years.